**If I delete my Linked billing app in the Claude Console, can I restore it later? And will my customers hear about it?**

No on both counts. Linked billing is part of Claude Platform OAuth, which is in beta, and deleting one of its apps is permanent. Every customer organization that linked to the app is unlinked. From that point, Claude API requests that bill a customer are refused, all of the app's OAuth tokens are revoked, and its client ID no longer works.

Anthropic sends your customers no email about the deletion. Notifying them is your job, so tell them before you delete the app.